Yesterday afternoon, procurement at a chat-widget company accepted its AWS deal for Claude. This morning a developer was told to switch on a compliance setting in the Claude Console and can't find the card for it.

The setting is HIPAA readiness on Claude Platform on AWS, enabled from the **HIPAA compliance** card. That card can take a day or more to appear after a private offer is accepted, so waiting may be enough. Meanwhile, the developer can confirm the three requirements:

* The organization has an active private offer for Claude Platform on AWS.
* The organization has no Zero Data Retention (ZDR) arrangement.
* The person signs in to the Claude Console with the Admin role.

If a requirement isn't met, or the card still doesn't appear, the next step is to contact the Anthropic account representative or the Anthropic sales team. Once enabled, HIPAA readiness is permanent for the organization.